A conversation with Claude may already hold a page, an artifact or some HTML, and the user may then say "host this", "give me a link to share this", "publish this page" or "put this online". For that situation the WeInc plugin provides put-page-online, which saves the exact page from the chat to WeInc, as described on the plugin's Claude marketplace listing.